**What can stop my connector review request for "Continue with Claude"?**

*Q: I'm about to request a review so people see "Continue with Claude" when they add my connector. What could block or kill that request?*

That feature is sign-up from your connector, part of the Signing in with Claude beta, in which a Claude dialog box offers **Continue with Claude** to people adding your connector. Two situations stop or cancel its connector review request. One is a change to your OAuth app (the one your live server uses) that starts a review of the app, which cancels an open request. The other is a data setting on your Claude Console organization, such as zero data retention, HIPAA readiness, or a customer-managed encryption key, which prevents submitting connectors in the Console.